Three variants describe the workspace coverage of an OpenTelemetry destination registered through the Claude API's beta Telemetry Destinations endpoints. They are named `BetaTelemetryDestinationWorkspacesAll`, `BetaTelemetryDestinationWorkspacesInclude` and `BetaTelemetryDestinationWorkspacesExclude`. To learn which of its workspaces a given telemetry destination covers, an organization looks at a value that takes one of these three forms, and the type that unites them is `BetaTelemetryDestinationWorkspaces`.